**Finding Endor Labs workflow agents for Claude Code**

A developer who wants Endor Labs workflow agents and setup inside Claude Code can get them from a plugin in the Claude plugin marketplace. The marketplace entry is identified as `ai-plugins`, which matches the name used in its description, Endor Labs AI Plugins. The title shown at the top of that entry is Endor Labs Agent Kit, so all three names refer to the same plugin.